**I see an ID starting with `slir_` in my `anthropic_beta_effective_spend_limits` results. That points to the request behind the automatic raise, correct?**

Correct. In the Anthropic Terraform provider, the value sits in `items.auto_raise.spend_limit_increase_request_id`, and it is the tagged ID (`slir_...`) of the spend-limit increase request whose automatic approval set this limit. It is a read-only string inside `auto_raise`, next to `expires_at` and `reverts_to`. Because `auto_raise` is `null` unless the row's `source` is the member's own per-user limit (type `user`) and that limit has an automatic raise, you will find the ID only on such rows.